Career exploration, job searching and employment research are the three activities that one Claude marketplace integration says it supports. The approach is to place a job database and company information directly inside a conversation with Claude, which the listing claims streamlines the process of looking for work. Both the data and the integration's name come from Indeed.